# Checklist: preparing Windows devices for Claude Desktop and Cowork

Work through these items on the devices that will receive the Claude Desktop MSIX.

**1. Review AppLocker.** Packaged apps may be restricted by AppLocker policies by default, and that can block Claude's MSIX. Confirm that your rules permit MSIX packages, or put Claude Desktop on the allowed applications list. Check your organization's security policies before editing anything.

**2. Turn on Virtual Machine Platform.** Claude Desktop for Windows needs this Windows feature to use Cowork. Most endpoint management solutions can install it for you; the manual equivalent is:

```powershell
Enable-WindowsOptionalFeature -Online -FeatureName VirtualMachinePlatform -All -NoRestart
```

**3. Schedule the restart.** The `-NoRestart` flag holds back the automatic restart so the deployment stays silent, yet the feature takes effect only after the machine restarts. Book a restart through your management tool.

**4. Know how to verify the feature.** A successful Claude install does not prove that the feature's services are registered. If Cowork later reports something like "Missing HCS services: HNS, vmcompute, vfpext," these two commands show whether the feature is enabled and its services exist:

```powershell
Get-WindowsOptionalFeature -Online -FeatureName VirtualMachinePlatform
Get-Service vmcompute, hns
```

A disabled feature or missing services call for enabling it again:

```powershell
Enable-WindowsOptionalFeature -Online -FeatureName VirtualMachinePlatform -All
```

**5. Tell users which kind of reboot counts.** After re-enabling, they should pick Restart rather than shutting down and powering back on. On machines with Windows Fast Startup enabled, the shutdown route can leave the virtualization services uninitialized.